A diagram of a dense explanation, a Socratic discussion, and an interactive explainer are three things Anthropic suggests a learner can request from Claude. They illustrate the company's claim that people and organizations who use AI well can build skills in virtually any subject. The claim is one of Claude Academy's learning design principles: "Once you learn to use AI, it can supercharge your learning on any topic."